**One cloud, several clients: why the vendor's name is not enough**

Knowing that a project "uses AWS" or "uses Google Cloud" doesn't identify the TypeScript client that it needs for Claude. Each of those two vendors has more than one route, and Anthropic's TypeScript SDK gives each route its own client class.

On AWS there are three. Two belong to Amazon Bedrock and share one package, `@anthropic-ai/bedrock-sdk`. The endpoint decides between them: `AnthropicBedrockMantle` goes with the `bedrock-mantle` endpoint, and `AnthropicBedrock` goes with the `InvokeModel` API on the `bedrock-runtime` endpoint. The third route, Claude Platform on AWS, has a separate package, `@anthropic-ai/aws-sdk`, whose `AnthropicAws` client is available in beta. That client accepts a workspace ID through the `workspaceId` constructor option or the `ANTHROPIC_AWS_WORKSPACE_ID` environment variable.

Claude Models on Google Cloud divides by who manages the offering. The Google managed offering uses `AnthropicVertex` from `@anthropic-ai/vertex-sdk`. The Anthropic managed offering uses `AnthropicGoogleCloud` from `@anthropic-ai/google-cloud-sdk`. This second client is in beta, and it takes `workspaceId` in its constructor or reads `ANTHROPIC_GOOGLE_CLOUD_WORKSPACE_ID`.

Microsoft Foundry is the simple case, with one package, `@anthropic-ai/foundry-sdk`, and one client, `AnthropicFoundry`.

That makes five packages and six clients, and every package installs with `npm install`:

```bash
npm install @anthropic-ai/bedrock-sdk       # AnthropicBedrockMantle, AnthropicBedrock
npm install @anthropic-ai/aws-sdk           # AnthropicAws (beta)
npm install @anthropic-ai/vertex-sdk        # AnthropicVertex
npm install @anthropic-ai/google-cloud-sdk  # AnthropicGoogleCloud (beta)
npm install @anthropic-ai/foundry-sdk       # AnthropicFoundry
```

For AWS, ask first whether the route is Bedrock or Claude Platform on AWS, and then which Bedrock endpoint. For Google Cloud, ask who manages the offering.